**Why won't Claude use my computer when I start a Cowork task on our Team plan?**

Computer use, which is in beta, doesn't work in tasks that you start with the "Cowork" option on a Team or Enterprise plan. On those two plans it works in the new Claude experience, the one that combines chat and Claude Cowork, and only after an owner of your organization turns it on. Ask an owner whether that has been done. Keep in mind that the feature is reaching organizations gradually, so your organization may not have it yet. The Help Center article "Set up computer use for Team and Enterprise plans" covers the setup.